Dispatchers at a bike-share company rely on an agent that polls dock levels every few minutes. Only recent readings matter, so the developer has been slicing old entries out of the message list by hand.

Tool result clearing, the `clear_tool_uses_20250919` strategy of context editing on the Claude API (beta header `context-management-2025-06-27`), replaces that slicing. Two options answer two separate questions. When does clearing begin? `trigger` sets the threshold that the prompt must exceed, and it defaults to 100,000 input tokens. What is left afterward? `keep` sets the number of recent tool use/result pairs, and it defaults to 3 tool uses. Removal begins with the oldest tool interactions. This entry in `context_management.edits` starts earlier and retains more:

```python
{
    "type": "clear_tool_uses_20250919",
    "trigger": {"type": "input_tokens", "value": 30000},
    "keep": {"type": "tool_uses", "value": 6},
}
```

Each clearing invalidates cached prompt prefixes.